**The `app.kubernetes.io/component=gateway` label as a pre-restart check**

`app.kubernetes.io/component=gateway` selects the gateway pods of a Claude Enterprise MCP tunnel on Helm. In a domain or ID correction with a setup-issued server certificate, you list them before the final restart:

```bash
kubectl -n mcp-tunnel get pods -l app.kubernetes.io/component=gateway
```

Proceed only when setup has passed, any rollout has ended, and the list shows no `Terminating` pod. The upgrade doesn't always replace the pods, so restart them yourself:

```bash
kubectl -n mcp-tunnel rollout restart deployment/mcp-tunnel
```